# Onboarding letter: where our tutoring app puts its instructions

Welcome to the team. Our language tutor runs on the Claude Messages API with `claude-opus-5-6`, and most of your early changes will be about telling Claude how to reply. These are the habits to learn first.

Anything that should hold from the opening turn goes in the request's top-level `system` field. "Correct the learner's grammar gently" lives there.

Some rules arrive late, such as when a learner switches to exam mode at turn twelve. On models that support it, the API takes a message with `"role": "system"` placed immediately after a user turn. That message carries exactly as much authority as the top-level field, and the only difference is when it begins to apply. It stays at the same position in all subsequent requests, and the prompt cache for everything ahead of it remains valid. Confirm that the model supports this before you rely on it.

You may have learned to force a reply's opening words with a prefill, which is an `assistant` message that the developer writes and places last in `messages`. We can't use one. Only Claude 4.5 and earlier models accept a prefill, and `claude-opus-5-6` answers with a 400 error whichever API version the request uses. Hand-written `assistant` messages earlier in the list are fine, because they don't count as prefills.

So our `messages` list always closes with a `user` message, and the technique depends on the goal:

- When the app needs JSON matching a schema, we use structured outputs.
- When it needs some other layout, such as a numbered vocabulary list, the system prompt describes that layout.
- When we only want the introductory sentence gone, the system prompt asks for a direct answer.